**I'm new to this. Can someone walk me through, in order, what happens when a user asks Claude a follow-up question through the Anthropic API?**

There are four steps, and your code drives all of them because the Anthropic API stores no conversation history.

1. Send your initial user message to Claude.
2. Take Claude's response and add it to your message list as an assistant message, which is a message marked as coming from Claude.
3. Add the follow-up question to the list as another user message.
4. Send the entire conversation history to Claude.

At step 4 the request holds three messages: the first question, Claude's reply, and the follow-up. Claude receives all of them at once, which gives it the context for answering the follow-up.